A marketing operations specialist suspects that her stalled reporting agent is pointing at something that has gone missing. She asks the team's Terraform user which failure names would match that theory.

He opens the schema of the `anthropic_beta_deployment` data source in the Anthropic Terraform provider. A deployment binds an agent to what it needs to run, such as an environment and credentials, and the failed run's error for a paused one sits at `paused_reason.error.error`. Five of its variants are "not found" errors: `environment_not_found_error`, `file_not_found_error`, `session_resource_not_found_error`, `skill_not_found_error` and `vault_not_found_error`. With the deployment paused on the `error` variant, he prints the attribute and compares the result with those five names:

```hcl
data "anthropic_beta_deployment" "reports" {
  deployment_id = var.deployment_id
}

output "run_error" {
  value = data.anthropic_beta_deployment.reports.paused_reason.error.error
}
```